A research scientist highlighted twenty lines of an analysis script a moment ago, just to read them more easily. Now she wants to ask Claude an unrelated question about plotting, and she doesn't want that highlighted code riding along with the message.

The Claude Code extension for VS Code shares selected text with Claude by default, and its prompt box shows a count of the selected lines. Beside that count is an **X**. Clicking it drops this one selection from her message.

The effect is limited to the current selection. Once she selects different text, the count comes back and the new selection is included again. That suits a one-off exclusion; to stop sending selections automatically, she would turn off the Attach Selection setting instead, which needs Claude Code v2.1.300 or later.